**Where outputs go and who allows cross-matter reading (product-legal plugin)**

Two decisions in Anthropic's claude-for-legal product-legal plugin are made outside the layer that manages client engagement folders, known as matters. Choosing where a work product is written belongs to the substantive skill producing it, which learns only which folder is currently active. Whether reading across matters is allowed follows from the `Cross-matter context:` flag in the practice-level CLAUDE.md, which the folder layer obeys without judging appropriateness itself. That folder-management layer is the matter-workspace skill.